**The `only` filter in `web_fetch` `url_sources`**

`{"type": "only"}` is a filter in the `url_sources` object of the Managed Agents `web_fetch` override that lets only the named tools' results contribute fetchable URLs. Its `tools` array needs between 1 and 128 `tool_reference` entries, each with a different `name`. An empty list is rejected; use "none" to allow no tool's results. It applies to the Claude API's beta Create Agent endpoint (`POST /v1/agents`, `anthropic-beta: managed-agents-2026-04-01`). Below, `search_docs` stands for a custom tool in the same `tools` array.

```json
{
  "name": "web_fetch",
  "url_sources": {
    "client_tool_results": {
      "type": "only",
      "tools": [{"type": "tool_reference", "name": "search_docs"}]
    }
  }
}
```